**Q: For a Zoom Video SDK Android app, I keep the SDK Key and Secret inside the app and create the token on the device. That's the normal setup, right?**

That differs from what the Zoom plugin's Video SDK Android preflight runbook (in `anthropics/knowledge-work-plugins`) specifies. According to the runbook, the Video SDK app credentials, the SDK Key and Secret, are stored server-side. The session token is a JWT (JSON Web Token) that your backend generates, so token creation belongs on the backend as well.

The runbook's credentials check has a third item. Before the app joins, the session fields must already be resolved: `sessionName`, `userName` and the role type. Its decision tree names a session field mismatch, along with an invalid or expired token, as the cause to suspect when a join fails immediately.